**Q: If the agents have the right technical capabilities, a mixed human-AI team should just work, right?**

Anthropic concluded otherwise. In its June 24, 2026 article "Building effective human-agent teams," the company said it had been testing the technology needed to make human-agent teams successful "for the last several months." It treats an agent's capabilities as the technical foundation for participating productively across a team of many humans, but says success takes more than that: teams also need specific ways of working and shared norms. The lessons in the article address that side, starting with working in public so agents have broad context, and giving every human and agent a defined role with the right tools.